Months ago, Ibrahim added an API key to his shell profile for a side project and forgot about it. Today he starts a Claude Code cloud session with `--cloud` and gets:

```text
Cloud sessions aren't available: api.anthropic.com didn't accept this session's credentials when Claude Code asked for your organization's policy. Cloud sessions use your claude.ai login. ANTHROPIC_API_KEY is set, so this session is using API-key auth — unset it (or run in a shell without it) to use cloud sessions.
```

His session is using the `ANTHROPIC_API_KEY` environment variable in place of his claude.ai login, and the API didn't accept it. From v2.1.296, the message can name such a credential. Ibrahim unsets the variable, or opens a shell without it, and runs the command again.